**Do users have to accept an administrator's setting?**

An administrator changing a setting for Claude Desktop on third-party (3P) may wonder whether each user must approve the new value first. No such approval is required when the value comes from the organization's settings on claude.ai, which Anthropic hosts and administrators edit in the **Desktop 3P** section. This holds for values set in the Enterprise Admin Console.